**Q: Surely the "put `messages` first" business only matters for the request that does the resuming? My opening request has nothing to resume yet.**

It covers every request body, the opening one included. On Claude Models on Google Cloud (Google managed), when you use prompt caching together with Resumable Messages (beta), each body must list `messages` before `resumption` and before any other top-level field that changes during the turn. Say you start with a small `max_tokens` and raise it when resuming: `max_tokens` is then a changing field and belongs after `messages` in all of the bodies. The condition is prompt caching; the rule is for turns that use it. The Python, Go, Java, and PHP SDKs follow a different instruction: keep `max_tokens` the same for the whole turn in place of ordering fields.